Tomás, a DevOps engineer, has a rollback routine in Claude Code that he triggers by hand a few times a year. A teammate also shared several routines that Tomás didn't write. He wants none of them occupying room in everyday sessions.

These routines are Claude Code skills. A skill's full content loads only when it is used, but Claude normally sees every skill's description at session start. For a skill that he invokes manually, Tomás can set `disable-model-invocation: true` for that skill, which keeps its description out of context until he needs it. For the skills he didn't write, the `skillOverrides` setting does the same thing from settings. His rollback skill gets the first option, and his teammate's skills get the second.